Wrapping the call in `try`/`except` seemed enough for a freight news summarizer written in Python. Then its parser crashed while looping over search results, even though the request to `claude-opus-5-6` had succeeded.

The cause is how the web search tool reports trouble. When the tool hits an error, such as a rate limit, the Claude API still answers with HTTP 200. The failure appears in the body, in the `web_search_tool_result` block:

```json
{
  "type": "web_search_tool_result",
  "tool_use_id": "srvtoolu_a93jad",
  "content": {
    "type": "web_search_tool_result_error",
    "error_code": "max_uses_exceeded"
  }
}
```

Here `content` is one error object, not the usual list of result blocks. The parser should check the shape before looping and read `error_code` when the type is `web_search_tool_result_error`. One case does fail the request itself: if an administrator has disabled web search for the organization, the Messages API returns a 400 `invalid_request_error`.